A team already running claude-sonnet-4-6 or claude-opus-4-5-20251101 can have Claude's scripts call its tools without changing models. The other Sonnet models able to do so are claude-sonnet-5, claude-sonnet-5-5 and claude-sonnet-5-6. On the Opus side, the list continues with claude-opus-4-6, claude-opus-4-7, claude-opus-4-8, claude-opus-5, claude-opus-5-5 and claude-opus-5-6. The Claude Platform capability they share is programmatic tool calling, which works through the code execution tool at `code_execution_20260120` or a newer version.